Package registries, container registries, cloud provider APIs, and common development domains make up the default allowlist for Claude Code cloud sessions. A cloud environment set to **Limited** network access allows that list when **Allow package managers** is checked. That combination of settings is how the environment named **Default** is configured, so its sessions can reach those hosts.